**Q: Does the hosting choice on a Claude deployment in Microsoft Foundry change anything for my code, or is it only about whose servers run the model? Our agent uploads spreadsheets and runs code on them.**

It changes the feature set. Foundry offers two options: Hosted on Azure and Hosted on Anthropic. Both are Anthropic-operated services and differ in whose infrastructure runs inference. Four features work only when the deployment is hosted on Anthropic: code execution, Agent Skills, programmatic tool calling, and the Files API. An Azure-hosted deployment answers requests that use them with `400 Bad Request`, and that rejection is by design.

If your agent relies on the Files API or code execution, deploy it hosted on Anthropic. In the new Foundry portal, use **Custom settings** and pick the matching **Model version**, because **Default settings** selects Azure hosting for models offered both ways.